**What's actually inside a checkpoint, and when do I get a new one?**

*First time working with the Access Transparency log in the Claude Compliance API. Everything mentions checkpoints, and I'm picturing a big snapshot of all the events.*

It is much smaller than that. In the Access Transparency transparency log (beta), a checkpoint is a brief text document stating three things: the origin that names the log, the log's current size, and the root hash. The log is a Merkle tree whose leaves are serialized events, and that root hash commits to all of them.

Anthropic publishes a fresh checkpoint each time the log grows. Every checkpoint is signed by at least one of the log's signing keys, and it may carry signatures from several.